**`issuer_url` and HTTPS**

The `issuer_url` setting holds the address of an identity provider that self-hosted Claude Managed Agents uses for sign-in. In an upgrade from 0.17.0 or earlier, a value that starts with `http://` blocks startup: the new release doesn't start until that provider uses HTTPS. The quickstart's mock sign-in provider is exempt from this rule.